A dealer in vintage glassware finds that many of his heavier Etsy items carry the postage settings he made for small trinkets. He needs to move them to the right settings, and he wants to know what customers will be charged before anything changes.

The skill for this is `change-shipping-profile`, included in the Bulk Edit Listings for Etsy plugin for Claude. It moves several Etsy listings to another delivery profile, also called a shipping profile, and the rates buyers will pay are shown first. The dealer therefore sees the postage costs ahead of the move. The skill is meant for a seller who wants to change shipping, switch the shipping profile or fix postage on many listings.